The GitHub App created by Claude Code's guided GitHub Enterprise Server setup, on Team and Enterprise plans, subscribes to eleven webhook events: `pull_request`, `issue_comment`, `pull_request_review_comment`, `pull_request_review`, `pull_request_review_thread`, `push`, `check_run`, `check_suite`, `status`, `merge_group`, and `release`. An instance that doesn't offer the `merge_group` event needs the manual setup instead, with that event and the Merge queues permission omitted.